Before recommending a proof-solving tool to colleagues, a department head asks for evidence of how it performed on real contest problems and whether it ever passed off a wrong answer as right. The README of the math-olympiad plugin, Anthropic's competition math solver for Claude Code, reports three validation results: 17 of 18 IMO and Putnam 2025 problems solved, 0 false positives, and 2 novel proofs found. These numbers are the README's own report, and they concern that set of 18 problems from 2025. The false-positive count is the one that answers the department head's second question, and it fits the plugin's stated design of saying "no confident solution" rather than bluffing.